During testing, a developer watches the reasoning panel of a Claude API application fill unevenly: several lines land together, a gap follows, and more lines land later. The printing loop is not necessarily at fault, even when it uses `flush=True` in Python on every piece. This is expected behavior for streaming thinking summaries, the pattern enabled by `"display": "summarized"`. The thinking text is delivered in bursts, meaning large chunks with pauses between them. Separately, on Claude Opus 5.6 and Claude Sonnet 5.6 the summary is sent once reasoning has finished.